Edge case handling evaluates how Claude performs on unusual or complex support tickets when it is used for ticket routing. The procedure is to create a test set made up of edge cases and measure routing accuracy on it, meaning the proportion of tickets sent to the right team or person on the first try. On these challenging inputs, the target is at least 80 percent accuracy.